**`slack_channel_id` and `slack_workspace_id` in Java, PHP, C# and Go**

`slack_channel_id` and `slack_workspace_id` are Claude Tag API names (beta, Claude Enterprise organizations only) that four SDK languages respell:

| SDK | Channel | Workspace |
| --- | --- | --- |
| Java | `slackChannelId` | `slackWorkspaceId` |
| PHP | `slackChannelID` | `slackWorkspaceID` |
| C#, Go | `SlackChannelID` | `SlackWorkspaceID` |

Under any spelling the meaning depends on position: Slack's own ID as a query parameter, and the API-issued `id` in a request body or a response.